**Q: claude-desktop-buddy: sweating vs. blinking LED. What's the difference?**

They are two separate states of the example desk pet in Anthropic's claude-desktop-buddy repository. Sweating and working is the `busy` state, which the pet enters when sessions are actively running. An alert pet with a blinking LED is in the `attention` state, which is triggered when an approval is pending, meaning that a permission prompt is waiting for an answer. You can answer that prompt from the device itself: button A on the front approves and button B on the right denies. The screen normally powers off after 30 seconds without interaction, but it stays on while an approval prompt is up.